**Idle rows in the Claude Code agent panel**

The agent panel, which lists the members of an experimental Claude Code agent team, keeps an idle teammate's row visible as long as any teammate or subagent is still working. During that time you can select the row to review the transcript or send more work. Once every agent in the panel is idle, idle rows hide after 30 seconds. A row reappears on that teammate's next turn, and the teammate stays running and addressable while hidden.